An open-source maintainer, Callum, used to move his GitHub CLI config aside before letting Claude Code run sandboxed commands on Linux. He wants the token hidden, the file still usable, and a lockout if the file's format ever changes.

One entry in Claude Code's `sandbox.credentials.files`, placed in his user settings, covers all three:

```json
{
  "sandbox": {
    "credentials": {
      "files": [
        {
          "path": "~/.config/gh/hosts.yml",
          "mode": "mask",
          "extract": "oauth_token:\\s*(\\S+)",
          "maskDuplicates": true,
          "onExtractNoMatch": "deny",
          "injectHosts": ["api.github.com"]
        }
      ]
    }
  }
}
```

`extract` masks the `oauth_token` value, `maskDuplicates` masks its copies elsewhere in the `gh` hosts file, and `onExtractNoMatch` makes the file unreadable if the pattern matches nothing. Substitution runs through the sandbox proxy, so he also needs `sandbox.network.tlsTerminate` and `api.github.com` in `sandbox.network.allowedDomains`. On macOS the file is unreadable in the sandbox instead.